**Total newcomer here. Security posture events keep mentioning "controls" and "attestations." What do those words mean, and where are they in the JSON?**

A security control is one recommended setting or practice. An attestation is a statement about that control, recorded by a person. A Security posture activity in the Compliance API Activity Feed spreads this over three fields:

```json
{
  "control": "directory_sync_enabled",
  "action": "attested",
  "status": "accepted_risk"
}
```

`control` names the control. `action` reports what happened to the control's attestation, and `attested` means one was recorded where none existed. `status` is the attestation's value, here Accepted risk: the control is not in place, and the organization accepts the risk. Both `action` and `status` describe the attestation.